`--scope org:admin` on `ant auth login` requests an organization-level credential, which Anthropic's beta Terraform provider needs for organization resources on the Claude API. The login works only for an organization admin. A profile that already exists keeps the base URL of its first login, so a second command sets the URL afterwards:

```bash
ant auth login --profile admin --scope org:admin --base-url https://api.anthropic.com
ant profile set base_url https://api.anthropic.com --profile admin
```